Five questions are asked of every key metric in the trend-analysis step of a product review. What is it today? Has it risen, fallen or held flat since the previous period, and across what timeframe? How does it stand against the target? Is the movement speeding up or slowing down? Are there sudden changes, spikes or drops? The checklist comes from metrics-review, a skill in the Product Management plugin that Anthropic hosts in anthropics/knowledge-work-plugins.